**I run Opus for everything and my Claude usage credits drain fast. What should I change?**

Start with the model: for most tasks, use the most efficient Haiku model or the most recent Sonnet model, which have lower token costs than Opus models. Other habits also reduce spending on usage credits, the pay-as-you-go balance for Pro, Max, and Ultra plans:

- If your plan has a session limit, schedule intensive work around the five-hour windows so included usage goes first.
- Open a new chat for each new topic to keep the context window small.
- Put documents you reference often in project knowledge rather than re-uploading them.
- Begin with a conservative spending cap and adjust it as needed.